Before a budget meeting, a finance analyst has a question about the company's data. She wants an answer she can inspect, with the numbers laid out and some indication of where they came from.

She can use the Hex interactive connector in Claude, which Anthropic announced on January 26, 2026 along with eight other tools. An interactive connector is a tool that appears right in the Claude conversation, delivered through MCP Apps, an extension to the Model Context Protocol. With Hex, she asks data questions and gets answers complete with interactive charts, tables and citations. The tables give her the figures, the charts can be interacted with, and the citations accompany the answer. She starts from claude.ai/directory, where apps are connected under the "featured" section.